**Decision guide: where to take something in the Model Context Protocol project**

The Model Context Protocol (MCP) project runs several channels, and the right one depends on what you are bringing.

**An idea, a feature request or a question about the protocol's design.** Start on the MCP Contributor Discord (discord.gg/modelcontextprotocol). It serves real-time coordination among people working on the protocol and its projects, including working group, interest group and SDK discussion. Replies are best-effort.

**A question about using MCP.** Begin with the documentation. The Contributor Discord is not a support channel.

**A bug you can reproduce.** Report it as an issue on the repository that it affects. In modelcontextprotocol/modelcontextprotocol, GitHub Issues are filed through the issue forms and cover reproducible bugs, scoped documentation tasks, and CI and release tasks.

**A Specification Enhancement Proposal (SEP).** Open a pull request to `seps/` in that repository. A SEP is not an issue.

**Meeting agendas, notes or announcements.** Look in GitHub Discussions for modelcontextprotocol/modelcontextprotocol, where agendas and notes sit in the Meeting Notes categories. Opening a discussion there requires write access to the repository, and ideas, feature requests and questions start on Discord instead.

**A vulnerability.** Use a security advisory and follow the MCP Security Policy. Never post a vulnerability in a public channel.

Two of these cases are easy to confuse. A bug that is also a vulnerability goes through a security advisory, even though it is reproducible. A wish for new behavior is a feature request, so it begins on Discord and not in the issue forms.